Two environments run the same crossword clue generator. Production is on Claude Sonnet 4.6, while staging was just pointed at Claude Sonnet 5 and now fails every call with a 400. Both send this fixed allowance for reasoning through the Anthropic PHP SDK:

```php
thinking: ['type' => 'enabled', 'budgetTokens' => 3000],
```

The thinking budget has a different status on the two models. Claude Opus 4.6 and Claude Sonnet 4.6 treat `budgetTokens` as deprecated. Claude Opus 4.7+, Sonnet 5+ and Fable / Mythos 5/5.1/5.2 have removed it, and they answer a request that contains it with a 400 error.

One change serves both environments, because adaptive thinking is the recommended mode for Claude 4.6+ models:

```php
thinking: ['type' => 'adaptive'],
```

In adaptive mode Claude chooses when and how much to think, so the clue generator no longer supplies a token count.